The dashboard for a job-description writer, sold to recruiting agencies, shows one number: the share of Claude calls that returned without an error. It sits at 100%, and the product manager reads that as proof that agency traffic has the protections the company offers.

The number can't show that. On Claude Platform, a Messages API request goes through the workspace that its credential acts on, and a request through the wrong workspace can succeed without Enterprise Frontier Safeguards (EFS). What needs checking is where each credential points:

- **CLI sign-in:** the active profile, confirmed with `ant auth status`.
- **Workload Identity Federation token:** `workspace_id` in the token exchange, if the federation rule covers more than one workspace.
- **A credential for more than one workspace:** the `anthropic-workspace-id` header.
- **A Developer API key for one workspace:** the key's scope.